**I'm admin of our staff org only. Can I link it for EFS myself?**

*Our customers already have Enterprise Frontier Safeguards on Claude. I administer the organization our employees use, so I figured I could link it on my own.*

Not with that role alone. Linking an internal organization (the separate one for staff use of Claude) for Enterprise Frontier Safeguards (EFS, in beta) requires being an admin of the organization that carries your customers' traffic and of every organization you link to it. Your customers already having EFS doesn't remove that requirement. Ask a colleague who is an admin of both organizations to do the linking. Once that's done, you can set up EFS yourself in the Claude Console.